A manager asks a data analyst whether her SQL-conventions plugin really improves Claude's answers or whether Claude Code would do just as well without it. Her plan was to uninstall the plugin, retype every prompt and compare the replies by eye.

`claude plugin eval` (Claude Code v2.1.269 or later) makes that comparison through `--ablation <mode>`, which controls whether each test case also runs without the plugin. Each side of the comparison is called an arm. The mode `with-without` adds a no-plugin baseline arm, so the results show what the plugin contributes. The mode `none` runs a single arm. If she omits the option, the mode is decided per case.

```bash
claude plugin eval . --ablation with-without
```

The baseline runs are real model calls too, counted against her plan's usage or API bill.